**Getting into the web portal without single sign-on**

If single sign-on fails or has not been connected yet, a Claude for Government tenant cannot fall back on a stored password or a local break-glass (emergency) account, because neither exists. Tenant administrators and Primary Owners still have a way into the web portal: a link that arrives by email and can be used once. They ask for it on the portal's sign-in page by selecting **Email me a sign-in link**.